Imagine a session with 5 subagent threads running and 20 idle, none of them archived. That session is full, because Claude Managed Agents (beta) counts an idle child until you archive it. Its primary thread is not part of the total, and neither advisor consultation threads nor a workflow run's threads would add to it. The rule at work is the limit of 25 child threads per session at a time.